**A prompt to repeat an action after re-authorizing**

Being asked to retry an action after signing in again partway through a session is expected behavior in the browser. It occurs when an MCP server has refused one request mid-session and new tokens have been obtained. The prompt comes from the MCP Inspector's web client, which leaves the retry to the user. On the command line there is nothing to repeat by hand, since the Inspector's CLI resends the refused request on its own.